**Clicks that miss on a full HD screen driven by Claude's coordinates**

A UI automation script assumes that a standard-tier Claude model sees a 1920×1080 screenshot at 1568×882, and every click lands noticeably away from its button. That size respects the 1,568 px edge limit but would cost 56 × 32 = 1,792 visual tokens, over the 1,568-token budget. Claude keeps the aspect ratio and takes the biggest size satisfying both limits, which is 1456×819. The fix is to compute the size with Anthropic's reference resize implementation, which tests both limits while searching along the long edge.